In the Claude API PHP SDK, `$client->messages->batches` is the entry point to the Message Batches API, which handles a group of message requests submitted together. Its `create()` method starts a new batch. The method takes a named argument, `requests:`, whose value is an array with one entry per request.

```php
$batch = $client->messages->batches->create(requests: [
    ['customID' => 'ticket-a', 'params' => ['model' => 'claude-opus-5-6', 'maxTokens' => 1024, 'messages' => [...]]],
    ['customID' => 'ticket-b', 'params' => [...]],
]);
```

The returned `$batch` has an `id`, which later calls such as `retrieve()` and `resultsStream()` accept.